Pinning is available for both kinds of attached skill in Claude Managed Agents (beta): Anthropic's pre-built skills and custom skills authored in a workspace. An entry in the agent's `skills` array that pins nothing falls back to `latest`, which can also be written out, as in this Python entry:

```python
{
    "type": "custom",
    "skill_id": "skill_01AbCdEfGhIjKlMnOpQrStUv",
    "version": "latest",
}
```

The optional field that carries the choice is `version`, capitalized as `Version` in the C# and Go SDKs.